**Checking enum schemas at two levels in MCP**

An enum schema can be tested from above, by asking whether it conforms to a meta-schema (a schema for schemas), and from below, by asking how it treats valid and invalid values. Both tests were applied to the example elicitation enum schemas proposed for the Model Context Protocol (MCP). The meta-schema was the proposed `EnumSchema`, and the tool was the JSON Schema Validator at jsonschemavalidator.net, where the validations were stored. This work is part of SEP-1330, the MCP proposal created on 2025-08-11.